**Checking whether any version of a mod is loaded after a failed reload**

To learn if a Claude Code mod still has its last working version loaded, look for its name on the `mods active` line, which `/plugin` shows when run at the Claude Code prompt. A narrow terminal can truncate the names, so make it wider first. Finding the name confirms that the earlier version is loaded. A missing name, or a missing line, means that nothing of the mod is loaded. This check is the one to make after seeing `reload failed: <reason>`.